A software engineer is helping her company's IP lawyer install an AI plugin. She expects the lawyer's preferences to be saved as structured keys and values, and asks why the setup produces paragraphs instead.

The ip-legal plugin in Anthropic's claude-for-legal repository separates two files on purpose. Its cold-start-interview skill tells Claude: "Don't write YAML in the practice profile." The practice profile, at `~/.claude/plugins/config/claude-for-legal/ip-legal/CLAUDE.md`, is prose with occasional tables. The portfolio register, which holds the user's registrations at `~/.claude/plugins/config/claude-for-legal/ip-legal/portfolio.yaml`, is the file written in YAML.

The skill describes the profile as a document about the user's practice that they will read and edit, and it tells Claude to use the lawyer's own words where possible. The paragraphs the engineer sees are the intended format, and writing YAML in the profile is listed among the skill's failure modes to avoid.